**Citation verification in the ip-legal cease-desist skill**

The cease-desist skill of the ip-legal plugin, published in Anthropic's claude-for-legal repository, treats every `[CITE:___]` placeholder as unverified until it has been run through a citator. The same applies to any cite carried over from a template or from provided authority. Before the cease-and-desist letter is sent, each cite must be verified as good law on a legal research platform. The skill's stated reason is that fabricated or misquoted cites in sent assertion letters are professional responsibility exposure.